# Code Review: Missing-Resource Handling in a Ruby MCP Server

**Change under review.** A Model Context Protocol (MCP) server built with the Ruby MCP SDK answers a request for an unknown URI with this fragment:

```json
"contents": []
```

**Comment 1: this choice falls to the author.** When MCP proposal SEP-2164 (created 2026-01-28, now Final) surveyed the SDKs, the Ruby SDK defined no resource-not-found code and left it to the server implementor. The Swift SDK likewise defined none, having no built-in handler.

**Comment 2 (blocking): drop the empty array.** Under SEP-2164, servers MUST NOT return an empty `contents` array for a non-existent resource. The array has two possible readings: the resource exists with no content, or the resource does not exist. A client cannot tell which one applies.

**Comment 3: send this JSON-RPC error instead.**

```json
{
  "jsonrpc": "2.0",
  "id": 2,
  "error": {
    "code": -32602,
    "message": "Resource not found",
    "data": {
      "uri": "file:///nonexistent.txt"
    }
  }
}
```

**Author's question: why Invalid Params?** `-32602` is JSON-RPC's standard code for invalid parameters, and SEP-2164 reasoned that a URI pointing at no resource is semantically one of those. The MCP TypeScript SDK already behaved this way when the proposal was written.

**Comment 4: keep `data.uri`.** The proposal says `data` SHOULD include the `uri` that was not found, so fill it with the URI from the failed request.

**Before merging.** SEP-2164 omits protocol changes made after finalization, so check the handler against the current MCP specification and its changelog.